Claude Code and Computer Use both appear near the end of Claude Academy's "Claude with Amazon Bedrock" course. Learners see Claude Code in action, enhancements with Model Context Protocol (MCP) servers, parallelizing Claude Code and automated debugging. Two lessons then cover Computer Use and how it works, and one covers the qualities of agents. These seven lessons make up the "Agents" module.